Printing what Claude said about an uploaded PDF involves a loop, because the reply comes back as a series of content blocks. The words are in the `text` property of the blocks whose `type` is `"text"`, so the code checks the type before reading that property. With `response` as the awaited result of `client.messages.create` in the TypeScript SDK, for a request that referenced a Files API document by `file_id`, the collection to loop over is `response.content`:

```typescript
for (const block of response.content) {
  if (block.type === "text") console.log(block.text);
}
```